A platform lead at a logistics firm runs her Claude Managed Agents sessions in a sandbox that her own team hosts. A colleague asks whether that choice means going without stored memory for the agent, and she wants a definite answer before planning the next quarter's work.

It does not. According to Anthropic's Claude changelog entry of August 19, 2026, Claude Managed Agents sessions in a self-hosted sandbox can attach memory stores too. A setup like hers is the self-hosted sandbox that the entry names, so her sessions qualify.

Workers handle the mechanics. The Python, TypeScript, and Go workers download each attached memory store into the sandbox and sync changes back. The same changelog entry, listed for the API account type, also introduced allowed and blocked domains for an agent's web search and web fetch tools.